# Glossary: release vocabulary of the Claude Enterprise Plugins API

These terms describe `POST /v1/organizations/plugins/{plugin_id}`, which needs an Enterprise Admin API key with `write:plugins`. The Plugins API is not available to Claude Platform (Claude Console) organizations or to organizations with HIPAA readiness enabled.

**Served version.** The version of a plugin that members receive, identified by `served_version_id`.

**Served-version change.** A request that selects an existing version. It carries no files and adds nothing to the version history. Members have the selected version before the response returns. That response is the whole plugin object, with fields such as `latest_version_id`, `manifest_version`, `content_scan`, `components` and `served_version_pinned: true`.

**Rollback.** A served-version change that names an earlier version.

**Promotion.** A served-version change that names a newer build, one that was stored without being served. Both directions use a single Python SDK method:

```python
client = anthropic.Anthropic()

plugin = client.organization.plugins.update(
    "plugin_01Hq3vX8kZcN2mB7pR4tY9wL",
    served_version_id="pluginver_01Jd5sK2nQ8wE4rT6yU1iO3p",
)
```

**Organization-owned.** The only kind of plugin this request accepts. A member-owned plugin returns `403`.

**Pin.** The state in which uploads are stored but not served automatically. Every successful change pins the plugin, and neither the API nor claude.ai can unpin it.

**Pin set through the API.** A further effect of each success. Saves in claude.ai stop changing the served version until someone picks a version in claude.ai or a publish into the plugin goes through. The pin itself survives both.

**Wait.** The condition of a version that is waiting for its content scan. A successful change cancels any wait: the waiting version stays stored, and members get it only if someone chooses it.